An infrastructure engineer named Dana runs several Claude Code self-hosted runners on machines whose hostnames are long generated strings. Each runner registers under that string, so nobody on her team can tell the build box from the staging box. She had considered renaming the machines just to get readable names.

Renaming is unnecessary as of Claude Code 2.1.248 (August 27, 2026), which added an override for the label a runner registers with. The label defaults to the hostname; the `--client-label` option replaces it:

```bash
claude self-hosted-runner --client-label build-box
```

Where an environment variable is more convenient than a command-line option, `SELF_HOSTED_RUNNER_CLIENT_LABEL` sets the same label:

```bash
SELF_HOSTED_RUNNER_CLIENT_LABEL=build-box claude self-hosted-runner
```

With neither set, the runner registers under its hostname.